**Q: Scripting CMEK setup on Claude Platform on AWS. If registration succeeds, can the script assume the key policy is correct?**

It shouldn't. For a customer-managed encryption key (CMEK), a key policy problem surfaces when you attach the key to a workspace, not when you register it. The attach call performs an encrypt/decrypt round, and that round validates the key implicitly. No separate validation step exists.

Put your error handling around the attach call, and treat its success as the signal that the AWS KMS key works. If it fails, check that the policy grants access to the `aws-external-anthropic.amazonaws.com` service principal.

For scripting, the external key endpoints are available and are authorized through IAM actions. You can also register and attach keys in the Claude Console.